**Q: We've always done our security review right before release. Can we keep that process once we roll out AI coding agents?**

Anthropic's guide "Scaling agentic coding across your organization" advises against it. Its sixth chapter, "Security first: protecting your codebase," says that security considerations aren't optional and are foundational to successful agentic coding adoption. The guide draws the contrast directly: in traditional development, security reviews happen at the end, while agentic tools require security-by-design thinking from day one. A team adopting an agentic coding tool such as Claude Code should therefore plan for security when the rollout begins, instead of leaving it as a final step before shipping.